Priya's multiplayer racing prototype syncs game state through the Zoom Video SDK on Windows, and her update loop produces messages faster than the SDK will accept. She wants a small piece of code that slows the sends down.

The command channel, which carries custom data between participants, allows 60 messages per second. The partner-built Zoom plugin in Anthropic's knowledge-work-plugins repository includes an example class, `RateLimitedSender`, that stays under it:

```cpp
class RateLimitedSender {
    std::chrono::steady_clock::time_point m_lastSend;
    static const int MIN_INTERVAL_MS = 17;  // ~60/sec
    
public:
    bool SendWithRateLimit(CommandHandler* handler, const std::wstring& cmd) {
        auto now = std::chrono::steady_clock::now();
        auto elapsed = std::chrono::duration_cast<std::chrono::milliseconds>(
            now - m_lastSend).count();
        
        if (elapsed < MIN_INTERVAL_MS) {
            std::this_thread::sleep_for(
                std::chrono::milliseconds(MIN_INTERVAL_MS - elapsed));
        }
        
        m_lastSend = std::chrono::steady_clock::now();
        return handler->SendToAll(cmd);
    }
};
```

`SendWithRateLimit` measures the time since the last send with `std::chrono::steady_clock`. If less than 17 ms has passed, it sleeps for the remainder. It then updates `m_lastSend` and calls `handler->SendToAll(cmd)`, where `CommandHandler` is the example's wrapper around the channel. A 17 ms interval works out to about 60 sends per second.